A departing contractor switched off the AWS KMS key behind a sports-commentary tool, and the developer who inherited the project fears that everything stored under it is gone for good.

That depends on whether the key was disabled or deleted. The tool's Claude Platform workspace has a customer-managed key (CMEK): Anthropic encrypts the workspace's data with a key that the customer holds, with access through Enterprise Frontier Safeguards (beta) or Enterprise Data Controls. Once a revoked or disabled key stops working, Anthropic can't decrypt what it protects. That state lasts until the customer re-enables the key or restores Anthropic's access to it, and revoking or disabling doesn't delete data.

Deletion is different, because deleting the key can't be undone. The developer should confirm that the key still exists in AWS KMS, leave it undeleted, and re-enable it.